Marcus, a backend developer, already has a nightly code review that Claude runs in the cloud. Now he wants it also to start when a pull request is opened and when his internal build tool sends a request. He hopes to arrange both from his terminal.

His review is a Claude Code cloud scheduled task (formerly a routine), a research preview feature on Pro, Max, Ultra, Team and Enterprise plans. The two additions follow different paths. A GitHub trigger, which reacts to repository events, can be added by asking Claude in the CLI or by editing the task on the web. An API trigger, which starts the task from an HTTP POST, can be added only on the web at claude.ai/code/routines, while creating or editing the task. The CLI can neither add an API trigger nor manage its token, so Marcus opens the browser for that part.